**Who does what when an Agent Skill falls short**

Picture a reporting Agent Skill whose `SKILL.md` says to exclude test accounts, and a report that included them anyway. Three parties share the fix, and each contributes something distinct.

| Party | Role | Contribution here |
|---|---|---|
| Claude B, a fresh Claude instance with the Skill loaded | Tests the Skill on real tasks and reveals gaps | Its query showed that the rule was overlooked |
| You | Supply domain expertise | You know test accounts don't belong in the report and describe what happened |
| Claude A, the instance that helps design and refine instructions | Identifies what agents need | It recommends changes to the Skill |

A useful message to Claude A reads: "I noticed Claude B forgot to filter test accounts when I asked for a regional report. The Skill mentions filtering, but maybe it's not prominent enough?"

Claude A has several remedies to offer for a rule that is present but missed. It could reorganize the file so the rule stands out, replace "always filter" with the firmer "MUST filter," or rework the workflow section.

Using Claude on both sides is the most effective way to develop a Skill, because Claude models are able to write effective instructions for agents and also to recognize which information agents require. Since Claude B's real usage drives each revision, improvements come from observed behavior and not from assumptions about what might go wrong.